**Accepting versus declining the matter offer in `/demand-draft`**

`/demand-draft`, a skill in the litigation-legal plugin of Anthropic's claude-for-legal repository, turns a completed demand intake into a draft demand letter. Near the end it asks the user whether to open a tracked matter for the dispute. The two answers lead to different instructions for Claude.

| | User accepts | User declines |
|---|---|---|
| Next step | Trigger `matter-intake` | Update the intake to `status: drafted` |
| Data involved | Counterparty, type, jurisdiction, `source: demand-letter`, initial theory and internal stakeholders, pre-populated from the intake | The status field, which later becomes `sent` |
| User's part | Review the pre-filled fields and confirm | Confirm the send before the status changes to `sent` |
| Result | A tracked matter in the plugin's `matters/_log.yaml` | A record kept only in `~/.claude/plugins/config/claude-for-legal/litigation-legal/demand-letters/` |

Two rules apply whichever answer is given. The first concerns delivery: the skill drafts and nothing more, and the user is the one who sends the letter.

The second concerns versions. Claude is instructed never to overwrite a draft that has been sent. Any revision made after sending goes into a new file such as `draft-v2.docx`, which leaves the earlier file intact. The skill's stated reason is that the history of sent versions is itself the record of what the counterparty received.